With no policies listed in the configuration, every requirement of a changed regulation is flagged as a new-policy gap, marked "no policy match" by default. A user who does have relevant policies can add them in one of two ways: run `/regulatory-legal:cold-start-interview --redo`, or edit `~/.claude/plugins/config/claude-for-legal/regulatory-legal/CLAUDE.md` directly. The diff then needs to be run again. This fallback for an empty policy library index, along with the message that explains it to the user, is defined in the `policy-diff` skill of the regulatory-legal plugin in Anthropic's claude-for-legal repository.